`tool_result` delivery of an untrusted file that others can edit needs very little harness code in a Claude conversation. Instruct Claude to read the file with a tool, and keep the file's contents out of that instruction, for example "Read AGENTS.md with the file-reading tool." The text then enters the conversation as the tool's output, in a `tool_result` block. Pasting the contents next to the request would defeat the purpose, since they would sit in message text where Claude reads instructions.